Shapes MCP, which connects Claude to live HR data, lists ten employee, organization and hierarchy tools at the start of its tool list in the Claude Marketplace. Eight relate to employees and the organization: `get_employees`, `get_employee`, `get_current_user`, `get_employee_field_types`, `get_employee_field_values`, `get_entities`, `get_profile_picture` and `employee_insights`. The remaining two are the hierarchy tools `get_reporting_chain` and `search_in_hierarchy`.